# Case study: two mistakes in a Kubernetes shutdown before upgrading to 0.20.0

Consider an operator of self-hosted Claude Managed Agents whose cluster is managed by Argo CD. To begin the upgrade, the operator scales the server to zero, deletes the sandbox pods afterward, and leaves Argo CD untouched.

**Mistake 1: the server went down first.** Sandboxes have to be stopped while the server still runs. Otherwise they lose any memory store files that they haven't saved. Stopping work is also where the maintenance window begins.

**Mistake 2: automated sync stayed on.** Argo CD, or any similar tool, can undo manual changes and restart what was just stopped. Sync should be off before anything is stopped, and it stays off until everything runs again and the tool's source matches what was deployed.

**The corrected sequence.** With sync disabled, capture the server Deployment's name. Empty output is a cue to check that `kubectl` points to the right cluster.

```bash
server=$(kubectl -n cma-server get deployment -l anthropic.com/role=server -o jsonpath='{.items[*].metadata.name}')
echo "$server"
```

Once clients have stopped sending messages, no session is running, and any outside workers' sessions are stopped, take down the dispatcher, the component that manages sandboxes, and end the sandbox pods. Run this block once per environment, altering only the namespace after `-n`:

```bash
kubectl -n cma scale deployment cma-dispatcher --replicas=0
kubectl -n cma wait --for=delete pod -l anthropic.com/role=dispatcher \
  --field-selector=status.phase=Running --timeout=2m
kubectl -n cma delete pod -l anthropic.com/role=sandbox
```

The servers go last:

```bash
kubectl -n cma-server scale deployment/$server --replicas=0
kubectl -n cma-server wait --for=delete pod -l anthropic.com/role=server --timeout=90s
```